**Q: Shared cart, separate browsers, several subagents. How, without MCP sessions?**

Use the explicit-handle pattern from SEP-2567, the Model Context Protocol proposal created 2026-03-11. A handle is an identifier that a server's creation tool returns and that later tool calls accept as an argument. The steps are:

1. The orchestrator calls `create_basket()` once and receives a `basket_id`.
2. It passes that `basket_id` to each subagent, so they all add to the same cart.
3. Each subagent separately calls `create_browser()` and receives its own `browser_id`.

The cart is shared because every subagent holds the same ID, and the browsers are isolated because each subagent holds a different one. The model decides what is shared and what is isolated per piece of state, instead of having one scope imposed on everything.